**Q: My local Cowork session is set to skip all approvals, yet the Artifact tool wouldn't read a file I pointed it at. Shouldn't skipping approvals let it read anything?**

Not for every file. Claude Code 2.1.268 (September 10, 2026) changed how the Artifact tool behaves in local Cowork sessions set to skip all approvals. It refuses a local file in two cases: when the file is outside the session's folders, and when the file is behind a symlink. Before the change, it read such a file without asking. Check whether your file is really inside one of the session's folders and whether the path you gave goes through a symlink, since either one causes the refusal.